An operations lead at a logistics firm has several projects running across her organization and wants to know, for last Tuesday, how much activity each one saw. She would like a script to pull the numbers rather than asking each team.

The Claude API has a beta organization analytics endpoint for this, called Get Project Usage. It returns activity broken down by project for a given day, so the answer covers one day and is organized per project. Her script sends a GET request to:

```
GET /v1/organizations/analytics/projects
```

Results use cursor-based pagination, meaning the list can be split across pages, with a cursor marking where the next page begins. Her script follows those cursors until it has every project's activity for that day.